`abuse-protection.md` is a reference file shipped with the `build-mcp-app` skill, one of three skills in Anthropic's `mcp-server-dev` plugin. It lives in the GitHub repository anthropics/claude-plugins-official at `plugins/mcp-server-dev/skills/build-mcp-app/references/abuse-protection.md`. Its subject is protecting authless hosted MCP servers, meaning servers that accept requests without a token, from abuse. It covers the lack of per-user identity, tiered rate limiting, the `trust proxy` setting, IP allowlisting and caching of upstream responses.